# Decision Guide: Matching a Marketing Goal to Ploy's Capabilities

Ploy is an AI marketing platform that can be added to Claude as a marketplace plugin. Its listing claims five capabilities. This guide pairs each one with the goal it addresses, and every capability is reported as the listing states it.

**If the site needs new or revised pages,** the relevant capability is page building. Ploy is described as both building pages and updating them so that they match the user's brand.

**If a campaign or a particular account needs its own destination,** look at landing pages. The listing says Ploy creates personalized landing pages for two uses, campaigns and target accounts.

**If the site is hard to find,** the matching claim concerns visibility. Ploy is said to improve how a website shows up in search engines and also in AI answers.

**If the goal is new leads,** Ploy offers two things to review: identified visitors to the website and form submissions.

**If the work depends on other systems,** consider workflows. According to the listing, Ploy runs marketing workflows that use the tools a user has connected and the user's business data.

| Goal | Capability claimed for Ploy |
|---|---|
| On-brand site content | Build and update pages |
| Targeted outreach | Personalized landing pages |
| Being found | Visibility in search engines and AI answers |
| Finding leads | Review of identified visitors and form submissions |
| Work across tools | Marketing workflows on connected tools and business data |